Analysts follow Yuki's research agent in a side panel, but the panel goes silent for long stretches while the agent moves from one tool call to the next. She wants brief notes on what it's doing without showing its reasoning.

On the Claude API, the short progress updates that Opus 5.5 and Sonnet 5.5 write between tool calls arrive as thinking. The thinking `display` field defaults to `"omitted"`, which sends no thinking to the client, so an interface on the default hides those notes too.

The `display` value `"updates"` does what Yuki wants: it keeps the reasoning hidden and returns the progress notes in readable form. It is in beta and requires the `thinking-display-updates-2026-08-18` header on her requests. If she later wants a readable summary of the thinking itself, `"summarized"` is the value for that.